A `traces/<id>.json` file has to be a `Turn[]` list already, since the built-in hillclimb adapter in the Claude API skill's eval tooling reads it directly in that form. A `Turn` is one transcript entry. Every tool call therefore gets an entry of its own, and so does every result:

```json
[
  { "role": "tool_call", "name": "get_weather", "content": "{ \"city\": \"Oslo\" }" },
  { "role": "tool_result", "content": "{ \"temp_c\": 4 }" }
]
```